A DevOps bot deployed the same build twice. The client started the deploy when the agent asked for it, then started it again when the session paused and listed that deploy as pending.

This can happen in a Claude Managed Agents session (beta, header `managed-agents-2026-04-01`) with async tools, the mode in which the agent can keep working while tool calls run. When nothing else runs while the client's tool works, the session goes idle with `requires_action`. The idle event's `event_ids` can list a call that the client already started. Here `E1` is the ID of the call's event:

```text
agent.custom_tool_use      E1, deploy
session.status_idle        requires_action, event_ids: [E1]
```

The second line isn't a new request. The client must run each call only once, so it should remember that it started `E1` and ignore any `session.status_idle` event that lists it again.